Grasp, a connector in the Claude marketplace, says in its listing that it brings "the most exhaustive private-market database" into Claude. The listing puts numbers on that claim: 100m+ companies, 500k+ buyers and 500k+ deals. It adds that the database comes "with data straight from the source." The superlative and the three figures are all claims that Grasp's listing makes about the product.